Three factors set how much hardware time a token consumes: the model in use, the token's direction (input going in or output coming out), and whether it was cached. That time, spent by a GPU or TPU running the model over the tokens, is called inference, and it is what a per-token bill actually pays for. The account comes from "Maximizing the value of your Claude Code sessions," which Lydia Hallie wrote and Anthropic published on August 14, 2026.